A systems administrator at a publishing house has a working list of folders that editors may attach in Claude Desktop on third-party (3P), written as simple paths. Now one folder needs different treatment, and he wonders whether he must list every subfolder or build a second list. Neither is necessary. Each entry in the `allowedWorkspaceFolders` managed setting is either a plain path string or an object with three fields:

- `path` is the folder path. It is required, and subfolders are included.
- `mode` is `rw` (read/write, the default) or `ro` (read-only).
- `isDefaultSelected`, when `true`, shows the folder already selected on the new-task page.

```json
[{"path": "~/Documents/Claude", "isDefaultSelected": true}, {"path": "/Volumes/Shared/Reference", "mode": "ro"}]
```

The first entry sets no `mode`, so it is read/write.